Claude API requests that keep reusing a cached prompt prefix keep the entry alive, because each use refreshes it with no extra charge for the refresh. The default window for that reuse is 5 minutes. An application whose calls arrive further apart can pay more for a longer window, which is the 1-hour cache duration of prompt caching.